**What do container egress rules buy me if I already validate URLs?** *I'm deciding whether the network work is worth it for our Claude browser agent.*

They cover what no URL check can see. In the beta browser toolset (Python and TypeScript SDKs), the URL policy inspects only `navigate` URLs, so a clicked link or a redirect gets past it. Egress rules, meaning outbound network restrictions on the container that runs the browser, can block private network ranges and link-local addresses, including the cloud metadata address `169.254.169.254`.

Know their limits before relying on them. Rules enforced outside the container can't block loopback (`localhost`, `127.0.0.1`). Egress rules also don't stop `file:` or `javascript:` URLs, which your driver, the code operating the browser, has to refuse itself.